Ten seconds of a business owner's attention is weighed against a worker's correct pay and the crew's trust in the whole system. That trade-off is the reason given for asking about a missed clock-out instead of guessing it. A guessed time yields a plausible paycheck whose error goes unnoticed, while the true time is known only to the employee and the owner. This argument comes from the anomaly rules of payroll-prep, a skill in Anthropic's Small Business plugin, whose flags never auto-correct.